**Reading your own logs: access to the bucket and key under Enterprise Frontier Safeguards**

A workspace on Claude Platform on AWS that uses Enterprise Frontier Safeguards (EFS, in beta) depends on an Amazon S3 bucket that you own and, optionally, on a customer-managed key that you create in AWS KMS. Your own AWS CloudTrail logs show who reaches each resource, and each has a different expected caller.

For the bucket, the evidence is in CloudTrail's **Event history**, and the region to open is `us-east-2`. That holds even when the bucket itself lives somewhere else. The events of interest are `AssumeRole` calls into the IAM roles that your setup created. All of them should originate from the Anthropic AWS account named in your setup file. Setup files from the Claude Console name account `804820989669`.

For the key, the evidence is `Encrypt` or `Decrypt` calls, which show up once the key takes effect. Their count won't match your request count, since CloudTrail doesn't show a call for each request. What matters is identity: any call that didn't come from your team should have `userIdentity.invokedBy` set to `aws-external-anthropic.amazonaws.com`. This is the AWS service principal that your key policy allows.

The bucket check therefore compares an AWS account ID, while the key check compares a service principal. In both cases a different caller calls for the same response, which is to contact your Anthropic account team.